Imagine several SPIRE workloads registered under `spiffe://prod.example.com/ns/inference/`, of which only `sa/worker` should use a given Anthropic service account for the Claude API. The federation rule should then carry the exact ID, `spiffe://prod.example.com/ns/inference/sa/worker`. Widening it to `spiffe://prod.example.com/ns/inference/*` fits only if all of them should share that account, and a more intricate pattern needs a CEL (Common Expression Language) `condition`. The field that accepts the exact or starred value, reading SPIFFE IDs as opaque text, is `subject_prefix`.